# Alerting spec: which Compliance API failures should reach a person

A client of Claude Platform's Compliance API can absorb most failures on its own. This specification separates those from the ones worth an alert.

**Retry silently**

- Status 502, 503, 504, or 529 in the general case. Back off exponentially from 1 second, doubling to at most 60.
- A 429 with `error.details.error_code` set to `transcript_read_server_busy`. It comes solely from `GET /v1/compliance/apps/sessions/local/{session_id}/messages`, on a page of a very large session, in either `order`. Pause for `retry-after` seconds and repeat the request without edits, keeping its `page` value or its lack of one. Do so again if the error returns. With no `retry-after` header, use the 1-to-60-second backoff.

**Stop the routine backoff and notify**

- A 500 with `x-should-retry: false`. The Anthropic SDK stops here automatically. A generic library that retries all 5xx responses needs an explicit check for the header.
- A 503 coded `deletion_not_run` that carries `x-should-retry: false`.
- A 503 coded `organization_data_location_unknown`.
- One of the local session 503s tied to an organization's settings or encryption key instead of load. Local sessions are those that run on users' machines.
- A 503 from the Security posture endpoint, since it can persist for one organization.

**Alert on a trend**

Count `transcript_read_server_busy` per run. A single occurrence needs no action, but recurrence across runs is the point at which to contact your Anthropic representative.

**Fields to record**

Store the status code, `error.type`, `error.details.error_code` when present, and the `request-id` response header. The representative needs that last value with the report.